**Assigning and unassigning numbers on a Zoom Phone call queue**

To give a Zoom Phone call queue its numbers, POST to `/phone/call_queues/{callQueueId}/phone_numbers` (`assignPhoneToCallQueue`). Sending DELETE to that same path unassigns every number, even though its operation ID, `unassignAPhoneNumCallQueue`, reads as if it covered one. Removing just one number uses DELETE `/phone/call_queues/{callQueueId}/phone_numbers/{phoneNumberId}`, which the Zoom plugin's Phone API reference in Anthropic's knowledge-work-plugins repository names `unAssignPhoneNumCallQueue`.